**Server cert renewals on a Claude Enterprise MCP tunnel: my job or the stack's?**

That depends on which of the three certificate options you installed. With a setup token, the tunnel stack's setup component issues the server certificate and renews it. The same holds for the "your own CA" option: you created the certificate authority (CA), but the setup component still handles issuing and renewal of the server certificate.

The job becomes yours only under "your own server certificate." There you issue the certificate for the stack's proxy, and you also check it and renew it.

Don't confuse this with the expiry of the CA itself. You replace the CA in time under every option.